At a game studio, half the programmers use Claude Code in a terminal and half use the Code tab in Claude Desktop. The studio's administrator has limited which models the team can use and wonders whether the graphical app is a way around the limit.

It isn't. Model restrictions such as the `availableModels` managed setting are enforced in Desktop's Claude Code sessions the same way as in the terminal CLI.

What he has to check is delivery, because the managed settings that reach a Desktop session depend on where the session runs. A local session applies a managed settings file deployed to disk. A cloud session on Anthropic-managed VMs receives server-managed settings from the admin console and no device-deployed files. An SSH session reads the file on the remote host unless a higher-ranked source takes priority. These controls are for organizations on Team or Enterprise plans.